**Default reach of a first credential in Claude's connectors**

The **Claude's connectors** tab in Claude Tag gives wide reach to the first credential added for a service. For PagerDuty, as for other services, that first credential is on in every workspace and channel as soon as it is saved. An admin who wants it available in fewer places should look at where a new connector applies before saving, which means before clicking **Connect**.